# Troubleshooting: Claude Seems to Mix Up Instructions and Inserted Data

**Applies to:** prompts for Claude on Amazon Bedrock that are assembled from a template, with data interpolated (inserted at placeholders) alongside the instructions.

**Symptom.** A prompt asks for an analysis of 20 pages of sales records, and the responses suggest that Claude hasn't separated the request from the records.

**Likely cause.** The prompt has no clear boundaries. Without them, Claude might have trouble distinguishing what it was told to do from the data it was given.

**Fix.** Put the template variable on its own line, between an opening and a closing XML tag that describe the content:

```
<sales_records>
{sales_records}
</sales_records>
```

The records now form a clearly separated part of the prompt.

**Check the tag name.** If the block is labeled `data` or `records`, consider `sales_records`. Specific names generally outperform generic ones.

**The same fix for input fields.** A meal plan prompt can enclose its interpolated values so that Claude recognizes them as external input about the athlete, meant to inform the plan:

```
<athlete_information>
- Height: {prompt_inputs["height"]}
- Weight: {prompt_inputs["weight"]}
- Goal: {prompt_inputs["goal"]}
- Dietary restrictions: {prompt_inputs["restrictions"]}
</athlete_information>
```

**Prevention.** Review other templates for the four conditions under which XML tags help most:

- Inserted content might be mistaken for instructions.
- The prompt carries a large amount of context or data.
- Several distinct types of content share one prompt.
- The divisions between parts of the prompt should be obvious.